The sample run in the Claude Cookbook recipe "Generate synthetic test data for your prompt template", where the model is `claude-sonnet-5-5`, shows how Claude planned a question for an Acme Corporation support bot. Its plan stated that a good test question needs information from more than one policy section and has a wrinkle, which checks that the bot reads the policies carefully instead of matching keywords. The generated customer had bought a Roadrunner Blender on clearance, found the motor giving off a burning smell, asked for a refund, and asked who pays return shipping.